A senior risk manager reads the morning write-up and sees that a credit desk's exposure has risen again. He wants to ask whether this continues the move from earlier in the week, and he wants to see how the explanation was reached before he puts his name to it.

The daily risk commentary agent in Anthropic's guide "The AI investment firm" is described as handling both needs. This is the agent that reads positions, sensitivities and market data each morning and drafts the sign-off commentary. According to the guide, it answers risk managers' follow-up questions with the context of prior days, so his question about earlier in the week can draw on those earlier days. The guide also says that the agent logs the reasoning behind everything it produces, which gives him a record to read for the credit desk explanation.